An engineer on a bank's internal help desk bot has approved a plan to merge two of its specialist agents and wants to know what happens from start to finish. In Anthropic's anthropics/single-agent-loop-kit repository, the single-agent-loop skill gives Claude the same routine for every change in the plan.

Claude makes the one change on its own branch or commit, then runs the eval as the next variant, meaning the next scored version of the system. It runs `scripts/compare.py` against the last variant that was kept. Then it checks in with the comparison and says whether it would keep, fix or revert, or rerun when the result is unclear. The engineer makes that call, not Claude. Afterwards Claude ticks the item in `single-loop/PLAN.md` and fills in its section under "Changes" with the numbers and the decision.